A user with fewer than 10 services connected to Claude, each in frequent use, has a clear recommended choice under the Tool access setting. The same choice suits anyone who depends on one particular connector working every time without fail. In both cases the mode to pick in Claude, Cowork, Claude Desktop, or Claude Mobile is Always available, which loads every connector up front in exchange for using more conversation space from the start.